Tired of reviewing every call to a weather MCP server, Tomasz tried to loosen the rules for that server alone. His travel-planning agent uses the TypeScript Agent SDK and its session runs in `default` mode, so he called `q.setMcpPermissionModeOverride("weather", "auto")` on the `Query` object. Nothing changed.

The method is designed to behave that way. An override from `setMcpPermissionModeOverride()` takes effect only while the session is in a mode that skips per-action prompts, namely `bypassPermissions` or `auto`. Claude Code ignores it in every other session mode, so the override can never widen what the session allows. Its purpose is to put a stricter mode on one server's tools in a session that otherwise skips prompts.

To change the mode of the whole session, Tomasz would call `setPermissionMode()`. Both methods work only in streaming input mode, and the override requires TypeScript SDK v0.3.187 or later.